**Who types the retailer password when Claude is connected to a store account**

To connect a store account such as Walmart, Target or Amazon to Claude through Subtotal, the shopper performs the retailer sign-in personally, after Claude supplies a secure link called a Subtotal Link. The retailer password is never seen by Claude, and Claude is unable to place orders, according to the marketplace listing that describes this process. That listing belongs to the Subtotal: For Shoppers plugin.